**`span.*` event types on List Events (Amazon Bedrock)**

Five `span.` values are listed for the `types[]` filter of the beta List Events endpoint for Managed Agents sessions on Amazon Bedrock:

- `span.model_request_start`
- `span.model_request_end`
- `span.outcome_evaluation_start`
- `span.outcome_evaluation_ongoing`
- `span.outcome_evaluation_end`

The three outcome evaluation types reference an `outcome_id` from a `user.define_outcome` event. Amazon Bedrock does not support outcomes, so a request that sends that event fails with a 400 error.